To copy appointments out of an old salon-booking program, a developer built an agent that operates the screen. Moving it to Claude Opus 5.5 on the Claude API brings a 400: `'claude-opus-5-5' does not support tool types: computer_20251124.`, followed by `Did you mean one of` and a list of accepted types.

The agent's `tools` array still declares the earlier computer tool, `computer_20251124`. Claude Opus 5.5 takes the computer toolset instead:

```json
{
  "tools": [{"type": "computer_toolset_20260801"}]
}
```

This entry needs no beta header, and it carries no `name` and no display size, so the developer removes those leftovers from the old declaration.

A later upgrade will not bring the old type back. Claude Opus 5.6 and Claude Sonnet 5.6 reject `computer_20251124` with a 400 as well, and for those two models the error applies on Amazon Bedrock too.